Most nights, a nutritionist who sells meal plans is answering Instagram messages and drafting posts until late. Before paying for an automation tool, she asks what other creators got out of it. In Anthropic's case study of ChatPlace, an AI growth platform built on Claude, active creators reported saving 15-20 hours per week across content production and DM management. They also reported revenue increases of 15-40%, which were attributed to consistent posting and faster responses to leads. Both ranges are figures reported by active users of the platform. One creator told the company, "It's like I finally hired a team, except it's just me and AI, and the AI already knows my business."